**Q: I've been summarizing error logs in my own words before asking Claude Code for help, since I figured a clean description beats a wall of raw output. Is that the right habit?**

It's better to hand over the artifact itself. Paste errors, logs, screenshots, and plan output directly into the Claude Code prompt, or type `@` to reference a file. Claude Code then reads the original material instead of your description of it. If the build output is saved in a file, the whole prompt can be one line:

```text
why is the build failing? @build.log
```

The `@build.log` part is the file reference. For output that isn't in a file, such as a Terraform plan or an error from your terminal, paste it into the prompt along with your question.